In the standard client tool loop of the Claude API, an application runs each tool and then formats its output as a `tool_result` block. For a user-defined tool that is slow, another order is available: return the `tool_result` block while the tool is still working, and deliver the output afterward. Taking this optional route means modifying the loop. The name for it is async tools.